**`distinct_user_count` in List User Activity**

`distinct_user_count` gives the number of distinct active users that a row represents. It appears in responses from List User Activity (`GET /v1/organizations/analytics/users`), a beta Claude API endpoint for Claude Enterprise organizations that needs a `read:analytics` key. The field has a value only on grouped rollups, which are requested with `group_by[]`, and it is null on per-user rows. In date-range mode, enabled by `starting_date`, it is recomputed as an exact distinct count of the group's active members over the requested window. It is never a sum of per-day values.